**Which Cowork admin settings apply to us?**

*I just became an owner of our Claude Team organization. A colleague's settings screen at another company looks nothing like mine. What do I actually control for Cowork?*

On Team and Enterprise plans, owners make three decisions about Cowork: who can use it, where its tasks run, and which actions need approval.

The setup you follow depends on what your members see. If **Chat** and **Cowork** still appear as separate options, the legacy Cowork admin settings apply to you. If your organization has **Chat and Cowork unified** turned on, you follow a different setup, the one for the new unified Claude experience, which has one version for Team organizations and another for Enterprise organizations. That difference may explain your colleague's screen.